A finance analyst ran a report at ten in the morning, expecting to see the cost of a large Claude job that finished at nine. The job was missing, and she wondered whether her query was wrong.

The likelier explanation is timing. In Anthropic's Usage and Cost Analytics API, the beta API that reports token usage and cost for Claude Console and Claude Enterprise organizations, data typically refreshes within 4 hours but can take up to 24 hours. A job that ended one hour ago falls well inside that window. She can run the report again in the afternoon, when the figures would typically be there. For numbers that go into a formal summary, waiting a full 24 hours covers the longest delay that Anthropic states.